The guard `if agent_id is None:` is one way to keep agent creation off the hot path in Python code for Claude Managed Agents (beta). A separate setup script is the other.

```python
if agent_id is None:
    ...  # call agents.create() here and persist the returned ID
# every run: call sessions.create() with agent_id
```

Without this split between setup and runtime, `agents.create()` executes on each invocation, which accumulates orphaned agents and pays the create latency for no benefit.